**An unparseable MCP server address blocks OAuth sign-in in Claude Code**

An OAuth sign-in to a remote MCP server can't start in Claude Code when the server's configured `url` fails to parse as a URL. If a more specific configuration problem exists for that server, Claude Code reports that one instead. Otherwise the shell command `claude mcp login <name>` responds with the missing-or-invalid-URL error:

```text
Couldn't complete authentication for "<name>": This server's URL is missing or not a valid URL, so sign-in can't start. Fix the URL in its MCP config (or set the environment variable it uses) and try again.
```